Either `external_key` event can be lost when a customer-managed encryption key sits unused. In Claude Platform organization webhooks (beta, Claude API), `external_key.failed` might not come if no request uses the key, because Anthropic sees a refusal only during such a request. `external_key.recovered` might not come if no request uses the key within about a day of the last refusal, the point where Anthropic stops waiting for a success. Once you've fixed a key, validate it again and recheck its workspaces without holding out for the recovery event.